**Q: Can Claude Code telemetry tell me how a skill got triggered?**

It can as of Claude Code 2.1.126, through the OpenTelemetry event `claude_code.skill_activated`. That release made two changes to the event. First, it now fires for slash commands that a user types. Second, it carries a new attribute named `invocation_trigger`, which records what triggered the skill. The attribute takes one of three values: `"user-slash"`, `"claude-proactive"` or `"nested-skill"`. If you collect Claude Code's OpenTelemetry events, you can group `claude_code.skill_activated` events by `invocation_trigger` to separate those three kinds of activation.